**The parameter list of PHP `with()` on API version 2026-10-21**

`with()` is the static method that builds an object such as `ManagedAgentsTextBlock` in the Claude PHP SDK. In the SDK release for API version `2026-10-21`, it has no `type` parameter on classes where `type` is required and can hold only one value.

```php
ManagedAgentsTextBlock::with(text: 'Hello Claude!');
```

A named call that still includes `type:` makes PHP throw "Unknown named parameter". A positional call is affected differently: every argument that followed `type` now belongs one place earlier.